Every first message that a ski resort's trail-report agent receives starts with a hand-written preamble: "You have a notes folder, here is where it lives, you may edit it." The developer keeps it in sync by hand and fears the agent would overlook the folder otherwise.

The preamble can go. When a memory store (public beta, persistent text files mounted into the container) is attached to a Claude Managed Agents session, a short description of the mount is injected into the system prompt automatically. It covers the name, path, access level and `instructions`.

Guidance specific to one session belongs in that optional `instructions` field, which takes up to 4,096 characters and supplements the store's own `name` and `description`. A Python resource entry:

```python
{
    "type": "memory_store",
    "memory_store_id": store.id,
    "instructions": "Grooming log. Review yesterday's entries before drafting.",
}
```